To save time, a developer at a farm-equipment rental marketplace plans to open an existing Argo CD Application, the one that already links Claude Enterprise to the booking system, and repoint it for a second deployment.

The shortcut would break the first link. That Application runs an MCP tunnel stack, the software in the cluster that connects Claude Enterprise to internal MCP servers, and reusing the Application of a running tunnel stack replaces that stack.

The second deployment needs an Application of its own. Its name is the install's name, the one used when the install's connect token was stored. Its destination is the namespace that has the same name. For an install called `mcp-tunnel`, both the Application and the destination namespace are `mcp-tunnel`.